Seo-yeon coordinates a website launch and notices that the payment page task cannot start until the security review finishes. She wants Linear to record that dependency, and she has also spotted two tickets describing the same problem.

Both cases use one mutation in the Linear GraphQL API. The linear-api skill's reference in Anthropic's claude-tag-plugins repository gives it as follows:

```graphql
issueRelationCreate(input: {issueId, relatedIssueId, type})
```

It links two issues, named by `issueId` and `relatedIssueId`, and `type` is one of four values: `blocks`, `duplicate`, `related` or `similar`. Seo-yeon chooses `blocks` for the review and the payment page, and `duplicate` for the repeated tickets. The values `related` and `similar` remain available for other links between issues.